# Questions and answers: unfinished work in a Message Batch

The Message Batches API processes groups of Claude Messages requests asynchronously. Work can be left unfinished at the batch level through cancellation, or within one result through a paused turn.

**I canceled a batch. Why does `request_counts` show nothing under `canceled`?**

The cancel call responds while the cancellation is still under way. In an example response for a two-request batch, the `message_batch` object has `processing_status: "canceling"`, and `request_counts` reports `processing: 2` with 0 for `succeeded`, `errored`, `canceled` and `expired`.

**Which fields show that the cancel call registered?**

In that example, `cancel_initiated_at` holds the timestamp `2024-09-24T18:39:03.114875Z` alongside the `canceling` status. Both `ended_at` and `results_url`, the download location for results, are `null` at that point.

**Is everything lost when a batch is canceled?**

Not necessarily. A canceled batch might hold partial results for requests that were processed before the cancellation. Check them once the status reaches `ended`. A request that was stopped before it could be sent to the model has the result type `canceled` and is not billed.

**How does a paused turn differ from a canceled request?**

A `canceled` request never reached the model. A result with `stop_reason: "pause_turn"` comes from the server-side agentic loop that runs server tools such as web search, and it marks a turn that started but did not complete.

**My request enabled Resumable Messages. How do I continue a pause?**

With Resumable Messages, which is in beta, the continuation goes in a later batch. Include the resumption token together with the paused content, and send it promptly, as the token can expire soon after the batch ends.